Before each release, Diego edits his team's CLAUDE.md to say "focus on the migration scripts," runs his Claude Agent SDK agent, and then reverts the edit. Twice he has forgotten the revert and committed the temporary line.

He doesn't have to choose between a saved file and one-off instructions, because the SDK's customization approaches compose. CLAUDE.md or a persistent output style carries the long-lived behavior. The `append` field on the `claude_code` preset, the Claude Code CLI's system prompt, adds instructions for a single session on top, and the saved configuration stays untouched.

In Python, the release run's options would include:

```python
system_prompt={
    "type": "preset",
    "preset": "claude_code",
    "append": "For this run, focus on the migration scripts.",
}
```

The appended text lasts for that session only, so Diego has nothing to undo afterwards.